**Decision guide: which structured outputs topic answers the question**

Developers using structured outputs, which constrain Claude's response to a JSON schema sent in `output_config.format`, tend to ask three kinds of question. Each kind belongs to a different topic on Claude Platform.

**How do I send a schema that is not a type in my language?** Use a raw JSON schema. This fits a schema loaded from a file, taken from an OpenAPI spec, or assembled by code at runtime. In the PHP SDK, the schema goes in as an associative array passed to `JSONOutputFormat::with()` inside `OutputConfig::with()`, and `json_decode()` reads the text of the response.

**What governs the schema itself?** Turn to the schema rules. A 400 error caused by an unsupported feature points to the part about supported JSON Schema features. A concern about the sequence of fields falls under property order. A worry that a schema has grown too elaborate falls under complexity limits, and questions about how schemas get compiled fall under schema compilation. Those four areas make up the rules.

**What does my SDK do to the schema?** Turn to the SDK helpers. They deal with the transformations that SDKs apply to schemas, and they carry language-specific options for PHP, Ruby and Java. For Rust, the function `anthropic::json_schema::transform()` is the way to move constraints the API does not support into field descriptions.

Two preparation steps apply to every raw schema, whichever language sends it. Set `additionalProperties` to `false` on each object, and strip keywords outside JSON Schema, with OpenAPI's `nullable` as the typical case.